**Q: Honestly, I don't know enough to ask for anything specific. If I just type "help me with cost basis" with the TRES Finance plugin installed, what is Claude told to do?**

A: The tres-cost-basis skill expects that many users will arrive with exactly that kind of general question. Its instruction for this case is to run its three steps in order and then show results. Step 1 is authenticating with `get_viewer` and confirming your organization if it is ambiguous. Step 2 checks that a cost basis strategy, such as FIFO, is defined and asks you to choose one if none is. Step 3 checks the calculation status and runs the calculation, or offers to re-run it if it has already finished.